The TLS certificate of the Claude Managed Agents sandbox dispatcher on Kubernetes is created with `openssl req -x509 ... -days 825` and has to be renewed before day 825. Renewal repeats the install steps: generate a new certificate, apply it again to the Secret `cma-dispatcher-tls` and the ConfigMap `cma-dispatcher-ca`, and restart the dispatcher. The certificate is its own CA, and sandboxes that are already running keep the old CA until they are replaced.